**Faster menu scanning, harder-to-read prices**

To cut latency, a restaurant app shrinks request size by saving menu photos as strongly compressed JPEGs, and the prices become difficult for Claude Haiku 4.5 to read. A second pass through WebP in lossy mode would raise the risk further, as repeated passes are especially harmful. Opening the files actually submitted to the Claude API, not the originals, shows whether the settings are acceptable. The tradeoff at work is lossy image compression.